Luis has a folder of help articles for an online pet shop and wants a chat assistant whose answers show which article they rest on. He is unsure how to arrange the articles and the customer's question in one request.

The Claude Cookbook's Citations notebook builds such a bot with the Claude API's citations feature. Each article becomes a citation-enabled document block. The documents go in one user message and the question goes in the next, as in this Python code:

```python
MODEL = "claude-sonnet-5-5"
documents.append({
    "type": "document",
    "source": {"type": "text", "media_type": "text/plain", "data": body},
    "title": title,
    "citations": {"enabled": True},
})

response = client.messages.create(
    model=MODEL,
    max_tokens=2048,
    system="You are a customer support bot working for PetWorld.",
    messages=[
        {"role": "user", "content": documents},
        {"role": "user", "content": [{"type": "text", "text": f"Here is the user's question: {QUESTION}"}]},
    ],
)
```

Luis repeats the `append` step for every article, and `client` is an `anthropic.Anthropic` instance. The system prompt above is shortened; the notebook's version also asks for short, helpful answers.